A software architect has two kinds of jobs to automate: a few that need careful reading of complicated material, and many small ones that must return fast. She doubts that a single model suits both. Cox Automotive handled this by matching Claude models to tasks, according to Anthropic's case study. The company could select Claude 3.5 Sonnet for complex tasks requiring deeper comprehension, such as analyzing its internal data catalog and generating detailed dataset table and column descriptions. It could use Claude 3.5 Haiku for high-volume, rapid-response scenarios. Both were available via API in Amazon Bedrock. This flexibility allowed Cox Automotive to balance performance and cost across its diverse automotive use cases.